**Q: Response from Claude Opus 5.5 stopped mid-paragraph. How do I get the rest?**

Send a new user turn that asks for it. A message such as "Continue exactly where you left off." does the job:

```python
{"role": "user", "content": "Continue exactly where you left off."}
```

This applies to every current model on the Claude API: Claude Opus 5.5, Claude Sonnet 5.5, Claude Fable 5.1 and Claude Haiku 5.5. The request must not end with an assistant message. That pattern, called an assistant prefill, draws a 400 error from all current models and works only on the legacy Claude Haiku 4.5. It's also worth checking your `max_tokens` setting, because current models accept up to 128K output tokens, which usually makes a single request sufficient.